Not every upload outcome shows up in a Claude Enterprise organization's Activity Feed. Nothing is written when a file is refused with no verdict, when it is refused over its size, or when it proceeds since Anthropic can't read whether the organization may use Inference hooks. Entries do appear for denied files and for files let through for lack of a verdict, but they note only that the event concerned a file. These rules apply to file checks, a beta capability of Inference hooks.